Under its AI Contribution Policy, the Model Context Protocol (MCP) project reserves the right to close a submission on either of two grounds. One is that the submission appears not to follow the disclosure policy, which requires contributors to declare AI assistance and its extent. The other is that the author does not clearly understand the changes they are proposing. Disclosure alone therefore does not protect a submission whose author lacks a clear understanding of it.